**Claude Tag records in the Compliance API**

Claude Tag gained a Compliance API record in the Claude Code 2.1.340 release of December 8, 2026. The record is made when Claude is first added to a Slack channel or first used in one, and it includes Slack IDs. The addition applied to Enterprise plans.